"Get help" is the menu item in Claude that leads to the support messenger. After logging in, click your initials or name in the lower left corner, select "Help," and then select "Get help." In the messenger you can search help resources or click "Send us a message" to chat with Fin, Anthropic's AI support bot. Click "Accept," pick your issue from the options, and add details when prompted. For users with Product Support access, such as Pro, Max and Ultra subscribers and Team and Enterprise plan owners, Fin passes along inquiries that need more investigation or the team's input.